# Security briefing: Chat SDK × Claude Managed Agents quickstart

The research chat in `managed-agents/chat-sdk` (`anthropics/claude-quickstarts`) faces two kinds of untrusted input: web pages that the agent reads and requests that browsers send. Its `skill.md` describes these defenses and their limits.

**Injected page, shell.** With open egress and automatic approval, a shell would give a prompt-injected page a way to exfiltrate data, and the chat UI cannot gate calls. `setup/create-agent.ts` sets `configs: [{ name: "bash", enabled: false }]`, leaving web search, web fetch and the file tools. Bash should return only with `permission_policy: { type: "always_ask" }` and a client that answers `user.tool_confirmation`, so that a human approves calls.

**Injected page, network.** Egress is unrestricted because the sandbox has neither secrets nor a shell. A fetched URL could still encode chat content, a risk for any web-researching agent. Forks handling sensitive conversations should use `limited` networking with an allowlist.

**Injected page, interface.** The page renders a fenced `card` block of JSON as a research card, and agent-authored text shares that renderer, so the fence can be imitated. Strict validation of numeric stats and session ID shape precedes any link. The stated worst case afterwards is a cosmetic box that links to the Anthropic Console.

**Unauthenticated browser.** The demo identity function, `getUser`, admits everyone as `local`. Anyone reaching the port could spend the owner's money on research turns, list sessions and replay transcripts, hence the default `127.0.0.1` binding in `src/main.ts`. Exposure requires a real lookup (NextAuth, Clerk, a session cookie) and per-user session routes, for example a user ID stored in session `metadata` at creation and filtered in `listSessions` and `ownedSession`.